Priya tests software for a living. While reviewing the plugins that her team uses to connect @claude to services such as Asana and Datadog, she found a security flaw, and she has since confirmed that it is real. Her question is where to send the report.

The plugins come from the GitHub repository anthropics/claude-tag-plugins, which Anthropic maintains, and the repository's SECURITY.md file names the channel. It says that Anthropic's security program is managed on HackerOne, and it asks that any validated vulnerability in the repository's functionality be reported through the HackerOne submission form. The request concerns validated vulnerabilities, and Priya's confirmed finding fits that description.

She opens the form that SECURITY.md links to and files her report there:

https://hackerone.com/4f1f16ba-10d3-4d09-9ecc-c721aad90f24/embedded_submissions/new